**Sessions waiting on a user in the self-hosted runner**

A session on Claude Code's self-hosted runner that had nothing left to do but wait for its user could be killed and reported as a failure before version 2.1.260. From that release, dated September 3, 2026, the session was released instead: it paused, and the next message could resume it. The flag whose behavior changed was `--kill-session-after-min`.